Jun built a note-taking integration for Claude over a few weekends. It works well for him, but the only instructions are in his head, and he wonders what reviewers will expect beyond working code when he tries to get it listed.

Claude's Connectors Directory sets requirements for every MCP connector submitted to it. The connector has to meet Anthropic's security standards, and it has to come with clear setup and usage instructions, so Jun needs to write down how to set it up and how to use it. Tool annotations and OAuth 2.0 for authenticated services are also on the list.

Local connectors carry one more requirement: they must include privacy policies, and a missing or incomplete policy results in immediate rejection. If Jun's server is local, he also cannot submit it on its own; it reaches the directory inside a plugin.